An internal assistant at a large retailer can reach thousands of functions covering payroll, shipping, purchasing, and store operations. Names, descriptions, and schemas sent in the `tools` parameter count as input tokens, so the developer wrote a keyword matcher that guesses which handful to send with each message.

The tool search tool (`tool_search`) on the Claude API is built for catalogs of this size. It lets Claude work with thousands of tools by discovering them and loading them on demand. It is a server tool, which means that the search runs on Anthropic's infrastructure with no handler code in the retailer's application. The retailer's own functions remain client tools. When Claude Opus 5.6 (`claude-opus-5-6`) calls the shipping lookup, for instance, the response carries a `tool_use` block, and the application runs the function and returns a `tool_result`.